**Full hostname and short key both defined: which wins?**

*My MCP tunnel proxy `routes` has an entry for the complete hostname and another for just the subdomain. And does the proxy rewrite URLs on the way through?*

The full hostname wins, because the proxy tries an exact match on the incoming hostname first. Only after that does it strip the `tunnel_domain` suffix (the base domain assigned to the tunnel) and look up the subdomain that remains.

No URL rewriting happens. Matching considers the hostname alone, and the request path and query string reach the upstream MCP server unchanged. A request for `/mcp?team=blue` arrives upstream as `/mcp?team=blue`, whichever route was selected. This describes MCP tunnels on Claude Platform, currently in research preview.